**Why do the getter methods on Anthropic Go SDK request unions hand back pointers?**

The pointer signals presence and lets you edit the value in place. A request union in the Anthropic Go SDK is a struct with one `Of`-prefixed field per variant, and its subproperties are reached through methods on that struct. Each method returns a pointer to the value if the value is present, so compare the result with `nil` before writing through it. Suppose `animal` is an illustrative `AnimalUnionParam` with `OfCat` and `OfDog` variants, where the cat has an owner with an address:

```go
if address := animal.GetOwner().GetAddress(); address != nil {
	address.ZipCode = 94304
}
```

The assignment runs only when an address exists.